Mei maintains a small web app and branched her agent's conversation to try a risky rewrite, assuming the experiment was sealed off. When she went back to the original conversation, the source files on disk had already been changed.

This is how forking works in the Claude Agent SDK. A fork, a new session that starts from a copy of another session's history, branches the conversation only. The filesystem is not branched. When a forked agent edits a file, the edit is real, and every session working in that same directory sees it, including the original one.

For branching and reverting file changes, the feature Mei needs is file checkpointing, which snapshots and reverts the file changes an agent made. Forking protects the original conversation history, while file checkpointing is what lets her undo the edits.